# Getting from zero to a first Claude API request

A first call to the Claude API has two prerequisites. One is an account on the Claude Console, which you create or sign in to at https://platform.claude.com/. The other is a credential, and you have two to choose from: a sign-in made through `ant`, Anthropic's command-line tool, or an API key. Once both exist, the request can travel by any of three routes: cURL, the `ant` CLI, or a short program built on an Anthropic SDK.

For work on your own development machine, the CLI sign-in is the recommended credential. An API key remains available as an alternative. Code that runs in CI, or on a server with an identity provider, should use Workload Identity Federation instead.

The sign-in path starts with installing `ant`. On macOS, Linux or Windows Subsystem for Linux (WSL), an install script does it:

```bash
curl -fsSL https://platform.claude.com/install/ant.sh | sh
```

Mac users who manage software with Homebrew can run this instead:

```bash
brew install anthropics/tap/ant
```

Signing in takes one command:

```bash
ant auth login
```

The command opens your browser. On the first sign-in it asks you to pick an organization, if you are a member of more than one, and then a workspace.

From that point both the Anthropic SDK and the `ant` CLI pick up the sign-in credentials automatically. The exception is an environment in which the variable `ANTHROPIC_API_KEY` is set.